**Q: We archived a few service accounts a while back. I assumed the `anthropic_service_accounts` data source in Terraform would list them alongside the rest unless I filtered them out. Isn't that how it works?**

No, the default runs the other way. In the Anthropic Terraform provider, the `anthropic_service_accounts` data source has an optional Boolean argument, `include_archived`, that controls whether archived resources are included, and it defaults to false. Archived service accounts are left out of the `items` list unless you ask for them:

```hcl
data "anthropic_service_accounts" "with_archived" {
  include_archived = true
}
```

With that setting, you can recognize the archived accounts in `items` because their `archived_at` attribute is set.